A travel booking company already screens prompts that its Claude Enterprise members send on claude.ai. Its platform engineer now wants uploads screened too, and she has started provisioning a second URL and a second secret.

Neither is needed. File checks, in beta under Inference hooks, use the same endpoint, signing secret and **Failure handling** setting as prompt checks. Her existing AI security server, the service that returns allow or deny verdicts, receives the file requests, called file frames, at the address it already exposes.

The shared **Failure handling** setting determines what happens to an upload if the server doesn't answer. Shadow mode, the rollout percentage and **Limit by role** also apply to file checks. Her work is to teach the current server to handle file frames, review those shared settings with uploads in mind, and turn on **Check files**.